# Which update type covers outside participants in Claude Meetings?

Claude Meetings lets members add Claude to their meetings. Several organization settings govern meetings that include outsiders, and each has its own update `type` in the Claude Compliance API. The updates appear in the `updates` array of a `ClaudeOrganizationSettingsUpdated` activity returned by `GET /v1/compliance/activities`. Match the question to the type.

**Did someone change whether Claude may join meetings with outsiders at all?** Look for `claude_meetings_external_guests_enabled`. It tracks the setting that lets Claude join meetings that include people from outside the organization. Its `current_value` and `previous_value` are boolean or null.

**Did the allowance for trusted guests change?** Use `claude_meetings_trusted_guests_enabled`, also boolean or null. A trusted guest is a person from outside the organization whom a member trusts.

**Did the ceiling on Claude's participation change?** That is `claude_meetings_guest_call_limit`, the most Claude may do in meetings with other external guests:

- `"answers"`: Claude may answer.
- `"asks_first"`: Claude may answer once a member approves it.
- `"only_transcribes"`: Claude may only transcribe.

The value can also be `"unspecified"` or null.

**Did the rule for posting connector replies change?** For meetings with other external guests, read `claude_meetings_reply_limit_guests`, which limits how replies from members' connectors post. Possible values are `"members_choose"`, `"never_post"`, `"require_review"`, `"unspecified"` and null.

For both of the last two types, a null `previous_value` indicates that the organization had not set the setting before the change, so the default applied.